**A marina app that misses tool requests whenever the Wi-Fi drops**

Berth availability at a marina lives in a local database, and a Go program lets a Claude Managed Agents session query it through a custom tool, meaning one that the application itself executes. The developer's home-made code watches for requests, runs the lookup and posts answers, but it loses track after every disconnect.

The Go SDK's session tool runner does this work. It executes the custom tool calls that are allowed, delivers their results to the session and reconnects.

```go
runner := client.Beta.Sessions.Events.NewToolRunner(runCtx, session.ID, anthropic.SessionToolRunnerOptions{
    Tools: []anthropic.BetaTool{checkBerth},
})
defer runner.Close()
```

Ranging over `runner.All()` drives it. Upgrade to the latest `github.com/anthropics/anthropic-sdk-go/v2` before adopting the runner, because an older one can execute a call that was denied. The app still needs its own event loop for confirmations and agent messages.